A product that uses Claude Platform OAuth (beta) gets its client ID from a registration with Anthropic. That same registration is what customers look at on the approval page, which shows a name, a logo, and what is being asked for. An Admin of the developer's own Claude organization sets it up in the Claude Console. The registration is called an OAuth app.